**Glossary of Claude Tag channel data, with each item's fate on removal**

Each entry names something connected to a Slack channel in Claude Tag and says what happens to it when the channel is removed. Removal is irreversible. Through the API, it is a beta operation for Claude Enterprise organizations.

**Artifacts.** Those published from the channel are deleted. An artifact can remain if a person now owns it, or if it was published before the channel got its current ID.

**Bundle attachments.** The channel's attachments to Bundles are deleted. The Bundles themselves and their contents are not.

**Enterprise Grid channel.** For a channel shared across an Enterprise Grid, memory and other data can remain. Checking the workspace's inherited setting doesn't show that Claude will stay off there, so keep such a channel and limit Claude in it if Claude must stay off.

**Memory.** This is what Claude keeps about the channel from one session to the next. Removal deletes it.

**Plugin, skill, and channel manager lists.** The channel's own lists are configuration that the Claude Tag API doesn't show, yet removal deletes them. Look at the channel in claude.ai first.

**Routines.** These scheduled tasks are deleted.

**Self-hosted runner files.** Files on your own runners can remain.

**Sessions and transcripts.** Both are deleted, even for sessions that are still running. Some sessions that were restarted or expired can remain, along with their transcripts. Export whatever you must keep before removal, and expect the transcripts to name the channel by its agent ID.

**Workspace notes.** Notes that Claude saved from the channel to the workspace can remain.